**When HR and accounting label the same team differently**

At a food distributor, the HR system identifies the warehouse team with one code and the accounting ledger uses another. A staff accountant keeps a sticky note of translations on her monitor and fixes mismatches by eye whenever she compares the roster to payroll.

In Claude Cowork, the fix is to put reference files in the working folder, the folder Claude reads from once given access in the Claude desktop app. She saves her translations as a cost-center crosswalk, a table that maps one system's codes to the other's, for example `cost-center-map.csv`, next to the roster export, headcount plan, and payroll register. During the headcount reconciliation, the crosswalk handles the cases where the HRIS (HR's employee records system) and the general ledger (GL) use different codes.